Years of work can go into a project whose obstacles prove insurmountable, and a rigorous risk assessment is meant to help prevent that. Once the risk profile is well understood, a scientist can proceed with confidence or pivot with clarity, and either result has value. On these grounds, Risk Assessment and Assumption Analysis, Skill 2 of the scientific-problem-selection skill in Anthropic's bio-research plugin, calls time spent on risk analysis the most valuable investment a scientist can make.